**Shortening the transcript directory name when hosting Claude Code**

*We host Claude Code and give every session a separate config directory. Can we pick our own short name for the folder that holds a project's transcripts?*

You can, with the `CLAUDE_CODE_PROJECT_DIR_NAME` environment variable. It arrived in Claude Code 2.1.234 on August 17, 2026, and it is meant for exactly your setup: hosts that assign each session its own config directory. Setting it lets the host choose a short name for the per-project transcript directory. The variable is optional, so hosts that don't need a custom name can leave it unset.